Someone using Claude on a personal plan does not have to switch anything on before Claude starts keeping notes that carry over between chats. The default setting on personal plans is for this carry-over, which Claude calls memory, to be active. Because Claude chooses what to record, a personal-plan user who has never looked at memory should open the memory area in Settings and check what has been saved.